Some part of an earnings-review agent has to open the untrusted transcripts and press releases. In Anthropic's Earnings Reviewer managed-agent template (repository `anthropics/financial-services`), exactly one of the three tiers does so, and it is tightly restricted: two tools, `Read` and `Grep`, zero connectors, and output in the form of length-capped, schema-validated JSON. The tier carrying these limits is named `transcript-reader`.